**Q: What does `spawn-runner hook timed out after 60000ms` mean? I never configured 60000 anywhere.**

That number is `--hook-timeout` expressed in milliseconds, and the flag defaults to 60 seconds. In Claude Code self-hosted environments (public beta, Team and Enterprise plans), the message means your `spawn-runner` hook, the script the orchestrator runs to start an on-demand runner, was still waiting when the timeout ended. After 10 such requests in a row, the session changes from **Queued** to **Failed** in the **Activity** tab. The orchestrator's log also gets a `timed out after` line. You see this default text as the spawn error when the hook wrote nothing to stderr. Otherwise, the spawn error is the hook's stderr tail.